Handing over requirements one message at a time feels natural in a chat, yet a vague request clarified across several user turns tends to cost token efficiency and, in some cases, performance. Writing out the whole coding task clearly and accurately before work begins helps maximize performance instead. The reason lies in Claude Opus 4.8 itself, which is more autonomous than earlier models and benefits from a well-specified task given upfront.